**A plan short enough to check between meetings**

Marta leads a small mobile team and has a few minutes between calls. She wants to see how Claude intends to build a feature and to answer its open points without scrolling through a long document.

The html-plan plugin is meant for this. It is a community plugin in the anthropics/claude-plugins-community GitHub repository, and it produces the implementation plan as one HTML page. Its README describes the result this way: "Get a plan you can read in a minute and answer in place." Marta runs `/html-plan` with a description of the task, reads the page, and gives her answers on it.

The repository carries a warning: it is deprecated and will be archived and then deleted. It directs people to claude.ai/plugins, and says plugins installed from its marketplace may stop loading and should be installed again from there.